How much chat history can a tabletop role-playing companion send along with each turn? Its developer hard-coded a guess months ago, and the guess has to be revisited whenever the configured Claude model changes.

The number in question is the context window, and the Claude API reports it per model. With the Claude API PHP SDK there is no need to list all models and search through them: `$client->models->retrieve($id)` fetches the single model with that ID, and its `maxInputTokens` is the context window.

```php
$id = 'claude-opus-5-6';
$model = $client->models->retrieve($id);
echo $model->maxInputTokens, "\n";
```

The companion can read that value at startup for whichever model ID is in its configuration and use it in place of the constant when it decides how many past turns to keep.